**Q: An older tutorial taught me to promisify event emitters by hand. Before I do that to a Claude stream in TypeScript, which events should resolve and which should reject?**

Skip the wrapper. With the Anthropic TypeScript SDK, putting a stream's `.on()` events inside `new Promise()` is an anti-pattern. The stream's `finalMessage()` method handles all completion, error and abort states internally, so choosing resolve and reject events yourself repeats work the SDK has already done. Keep `.on()` for reacting to content while it streams, and await `finalMessage()` for the outcome:

```typescript
const stream = client.messages.stream({
  model: "claude-opus-5-6",
  max_tokens: 64000,
  messages: [{ role: "user", content: "Name three sorting algorithms" }],
});

stream.on("text", (delta) => process.stdout.write(delta));
const message = await stream.finalMessage();
```

The value in `message` is the complete `Anthropic.Message` object.